A quality engineer sitting in on design reviews is tired of tables that show only final totals. She has to pull out a calculator to see why one motor option beat another, and nobody remembers where the scores came from.

The scored comparison table from the trade-study-report skill, in the Claude for Manufacturing plugin, is built to be reviewed. It lays out options × criteria, weighted and ranked, with every score cited to its source. Each cell shows its contribution, meaning normalized score × weight, beside the raw score, so a reader can see where a total came from without a calculator. The table also carries an explicit rank column, so the order does not have to be inferred from the totals. Claude produces this table in Step 7.